**How to discover and check a community legal skill**

Lawyers looking for community-built skills can get a starter-pack recommendation, along with a practice profile interview, from `/legal-builder-hub:cold-start-interview`. Suggestions based on activity in other plugins come from `/legal-builder-hub:related-skills-surfacer`, and searching watched registries is done with `/legal-builder-hub:registry-browser`. To evaluate a skill against the Design Framework there is `/legal-builder-hub:skills-qa`, while installation with trust checks goes through `/legal-builder-hub:skill-installer`. The plugin that supplies these commands is `legal-builder-hub`, part of Anthropic's Claude for Legal repository.